For a Claude Enterprise MCP tunnel deployed with Helm, using a setup token or your own certificate authority (CA), the end date of the server certificate comes from the install's secret:

```bash
kubectl -n mcp-tunnel get secret mcp-tunnel -o jsonpath='{.data.tls\.crt}' | base64 -d |
  openssl x509 -noout -enddate
```

Substitute your install name if it isn't `mcp-tunnel`. Working renewal keeps that date about 30 days away or more. The piece responsible is a CronJob whose failed Jobs deserve an alert: `mcp-tunnel-cert-renew`.